**Delegating, asking and tracking work in an Agent SDK agent**

When an agent built on the Claude Agent SDK starts a subagent, the built-in tool it calls is `Agent`. Invoking a skill goes through `Skill`, and putting a question to the user goes through `AskUserQuestion`. Keeping track of tasks relies on a pair, `TaskCreate` and `TaskUpdate`, which are not supplied automatically everywhere: for models that don't get task-tracking tools, Claude Code makes them available only after an opt-in. Together these five are the SDK's orchestration tools.